A crossword-puzzle publisher wants Claude to draft clues, paid for through the company's AWS account. Its developer typed the owner's work email into the organization form, and the owner opened the resulting message on a laptop that was already logged in under another address. The link led to a page complaining about the wrong identity.

This happens in the second phase of Claude Platform on AWS setup. After the AWS Console sign-up finishes, the browser goes to `platform.claude.com/partner-signup`, where the organization owner's email address is entered and a setup link is sent to that inbox. If following the link produces a **Signed in as a different account** page, the right move is to click **Log out and continue**. The page then reauthenticates with the email address that was entered during setup. The owner can go on to fill in the organization details form and click **Complete setup**.